**`repository_limit_exceeded` beyond the entry count**

A list well under 1000 entries can still draw `repository_limit_exceeded` (status `400`) from the Claude Tag API, a beta for Claude Enterprise organizations. The code also covers a Bundle that would hold access in more GitHub accounts, or to more repositories in one account, than a Bundle can:

```text
the bundle would hold access in more GitHub accounts, or to more repositories in one, than a bundle can
```

The other message, for the 1000-entry cap, notes that `owner/*` in `repositories` grants a whole GitHub organization. Either way, send a list that is within the repository limits.